**How to take over a half-built eval for a Claude app**

An eval for a Claude-powered application has three parts: a set of input examples, a way to run the app against each input (the harness or runner), and a way to grade each output (the grader). Teams often own some of these already. The steps below turn whatever exists into a working eval.

1. **List the existing pieces.** Look for test cases, a grader or scoring function, and a harness or script that runs the app over inputs. An informal spreadsheet of cases counts. Use what you find, build only what is absent, and state which pieces are reused and which are new before writing any code.

2. **Connect the old code instead of replacing it.** Put a wrapper around an existing grader and leave its logic alone. Give an existing harness a thin adapter that writes `results.jsonl` and `traces/` in the shape that the eval report reads. The report depends on that shape and on nothing else, so a fresh scaffold is unnecessary.

3. **Audit before deciding how much to keep.** If cases exist, read them, then check the cases, the runner and the grader.

4. **Put two questions to the app's owner.** Do the inputs still represent real traffic? Were the expected outputs written by a human, verified by a human, or generated by a model, and if so which model? Ask for these answers directly and do not infer them.

5. **Match reuse to trust.** When the audit and the owner both trust the eval, start from it and keep its grading. When only the inputs hold up, keep those and rebuild the grading. When the set is not trusted, it becomes one input source among several.